**Unanswered member calls in browser use conversations**

An unanswered member call is a `tool_use` block from an earlier turn, addressed to one of the browser use tool's member tools, that has no matching `tool_result`. The Claude API rejects a conversation containing one with `invalid_request_error` before Claude runs. There is no exemption for calls that were never carried out: when your executor stops after a failure, the remaining calls in that turn must be answered too, each with an `is_error: true` result reading `Not executed: an earlier action in this turn failed.`